The `fallback` block is the second of three content blocks touched by a mid-stream handover in server-side fallback, the Claude API beta that retries a refused request on another model. The events arrive in this order:

1. `content_block_stop` closes the block that was open.
2. `content_block_start` opens a block of type `fallback`.
3. `content_block_stop` closes that block, with no deltas between its start and stop.
4. `content_block_start` opens a new `text` block whose `text` is empty.